**Three questions a Claude tool definition answers**

To use a developer's function as a tool, Claude needs to know what the function is called, what it does and when it applies, and which arguments it takes. Each question has its own field. The function's identifier, for example "get_weather", goes in `name`. The purpose and the occasions for use go in `description`. The arguments, written as a JSON schema, go in `input_schema`. Together these three fields form the complete tool specification.